**Choosing a Component in the Meeting Prep Agent Plugin**

Four components of the Meeting Prep Agent plugin in the Claude marketplace each fit a different situation in client work. The question of who the audience is and what the occasion is points to the right one.

*A new client is being pitched.* The investment-proposal component creates professional investment proposals for prospective clients. A proposal covers the firm's approach, the proposed allocation, the expected outcomes and the fee structure, and pitching new clients is a stated use.

*A performance report has to go out to a client.* For this job the fit is client-report, which generates professional, client-facing performance reports. Each report carries portfolio returns, allocation breakdowns and market commentary, and the format is suitable for quarterly or annual distribution. The phrase "client report" is one of the triggers that the listing gives for it.

*A client review meeting is coming up.* Here client-review applies. It gathers account data into a concise, meeting-ready format made up of a portfolio performance summary, an allocation analysis, talking points and action items.

*Any client meeting is ahead.* The broadest case belongs to meeting-prep-agent, the component that shares the plugin's name. It assembles a briefing pack before a client or prospect meeting, with relationship history from the CRM, holdings and recent activity, market context and a suggested agenda.

The first two choices produce documents described as being for clients or prospective clients. The last two are described in terms of preparation that happens before a meeting.